**Q: New to Zoom Phone here. I assumed `phone:write:admin` only touches user settings, so desk phones, firmware and rooms need some other scope. Is that so?**

A: No, that scope covers hardware and site administration too. According to the classic OAuth scopes reference in the Zoom plugin (`partner-built/zoom-plugin` in `anthropics/knowledge-work-plugins`), `phone:write:admin` is associated with Sync deskphones, Add a firmware update rule, Update firmware update rule and Update provision template of a device. On the rooms and locations side, it lists Add a Zoom Room to a Zoom Phone, Assign phone numbers to a common area, Assign calling plans to a common area and Add an emergency service location. The scope's one-line description mentions all users' phone information, but its API list includes these as well.